**Offline access** is a setting on the **Permissions** tab of a Sign in with Claude app (beta), and turning it on is the first requirement for a refresh token. The second is adding `offline_access` to `scope` in Step 1, the authorization request. The user's approval page then asks whether your app may keep this access without another sign-in. As a field in a Python request body:

```python
"scope": "openid email offline_access",
```